Collaborative multi-agent systems let multiple specialized agents work together in real time, sharing information and coordinating actions to reach outcomes beyond any individual agent's capabilities. Anthropic's guide "Building Effective AI Agents" describes the agents in these systems as autonomous entities. It identifies the key differentiator from hierarchical systems: coordination emerges from agent interactions rather than being imposed by a central authority.